Engineers at a logistics firm keep messaging Carlos with questions about his finished dashboard design: how wide a panel is, what states a control has, what happens in unusual cases. He wants one document that answers these before the build starts.

The `/handoff` command in Anthropic's Design plugin, from the knowledge-work-plugins repository, generates a developer handoff spec. He runs:

```
/handoff
```

After he shares a Figma link, he gets a complete spec with measurements, design tokens, component states, interaction notes and edge cases.

Figma is optional. The command also works from a description or a screenshot. Connecting the Figma MCP, which links the plugin to Figma, is what supplies exact measurements and tokens.